A running Claude Managed Agents session can have its inference geography change partway through if its agent was never pinned and the workspace default changes. An unpinned agent does not lock in a geography: each model request takes whatever the workspace's `default_inference_geo` is when it is served. To fix the geography on the agent so it stops following that default, set `inference_geo` to `"us"` or `"global"` in the agent's `model` config. Managed Agents is in beta under the `managed-agents-2026-04-01` header.